Studio engineers using a mixing assistant already know what a compressor does, yet Claude Opus 4.8 sometimes explains it before giving a setting. The developer responded with a growing list of prohibitions: no definitions, no background, no recaps.

Adding instructions is the right move when a specific kind of verbosity, such as over-explaining, shows up in Claude Opus 4.8. The form of those instructions matters. Positive examples that show the appropriate level of concision tend to be more effective than negative examples or statements of what not to do. The developer swaps the list for a model answer:

```text
Users are professional engineers. Answer at this level of concision:
Q: The vocal sounds harsh in the chorus. First move?
A: Sweep a narrow EQ cut through the upper mids, then recheck in the full mix.
```